**What a workflow agent can see and touch**

In a Claude Code dynamic workflow (a run that Claude coordinates through a JavaScript script, available from CLI v2.1.154), each spawned agent is handed one prompt by the script and carries no earlier context. It shares the session's working directory, so files such as a draft report and its reference documents are within reach there. Tool access follows the allowlist that the user set up. These agents are called subagents, and every one of them is a complete Claude Code agent.